**When a client should stop reading a session with workflow runs**

Only two situations end a client loop that follows dynamic workflow runs in Claude Managed Agents (beta): the agent ended its turn with zero runs open, or the session terminated. A session that hit its budget (`budget_reached`) or whose agent gave up on an error (`retries_exhausted`) leaves the loop waiting unless the developer adds handling. This Python test, given the IDs of unfinished runs, names the two exit events:

```python
def should_stop(event, open_runs: set[str]) -> bool:
    if event.type == "session.status_terminated":
        return True
    return (event.type == "session.status_idle"
            and event.stop_reason.type == "end_turn"
            and not open_runs)
```